**Q: If a role shows up in the List Connector RBAC Roles response, that means it has access to the connector, right?**

No, presence in the list says nothing about access. `GET /v1/organizations/connectors/{connector_id}/rbac_roles`, in the beta Connectors API for Claude Enterprise organizations, returns one entry for every RBAC Role the organization has, whether that role grants the connector or not. To learn what a role grants, read the entry's `permission` field, where `blocked` marks a role that does not grant the connector.

Entries come in the same order in which the List RBAC Roles endpoint returns the roles. An empty list means the organization has no RBAC Roles; it does not mean that roles exist and none of them grants the connector.